For an internal dashboard, Wojciech copies every message from his agent loop into a slice, bumps a counter on each pass and sets a `done` flag at the end. The bookkeeping keeps drifting out of step with the real conversation.

The Anthropic Go SDK's tool runner, created with `client.Beta.Messages.NewToolRunner`, already tracks all of this and exposes it through four methods:

```go
lastMsg := runner.LastMessage()  // most recent assistant message
messages := runner.Messages()    // full conversation history (a copy)
count := runner.IterationCount() // iteration count

if runner.IsCompleted() {
	// ...
}
```

`LastMessage()` gives his dashboard Claude's latest reply, `IterationCount()` replaces the counter, and `IsCompleted()` replaces the flag. `Messages()` returns a copy of the history, so it suits display and logging. To add to the conversation itself he uses `runner.AppendMessages` or appends to `runner.Params.Messages`.